**Q: Can an error result still mention side effects? My failed click opened a tab and also started a download.**

It can't. With the browser use tool (`browser_toolset_20260801`) on the Claude API, a result marked `is_error: true` holds error text and no `browser_state` block, and `state_changes` must never be sent on it. The two side effects are then handled differently on the next successful result:

- **The download:** carry the event forward and report it there in `state_changes`, for example as `download_started`.
- **The tab:** don't send a late `tab_opened` entry. The tab simply appears in that result's `tabs` inventory, which lists every open tab.

Your executor therefore needs to hold pending download events across a failure, but not tab-opened events.